**Comparison: sharing an API key and linked billing on the Claude Platform**

A customer who wants to pay for Claude API usage on a third-party platform has usually done so by sharing an API key. Anthropic's linked billing (beta) on the Claude Platform is an alternative, which Anthropic describes as more secure.

| | Shared API key | Linked billing |
|---|---|---|
| What the customer does | Gives the platform a key | Links its Claude Platform organization to the platform |
| How usage reaches the customer's bill | Anyone who has the key can make requests billed to the customer, since a key works like a password | The platform sends requests, and Anthropic bills the linked organization directly |
| Where the key goes | To the platform | Nowhere, because customers' API keys never leave their organization |
| The platform's key duties | It has to keep the key safe | It has no customer keys to store, encrypt or rotate |

Under linked billing, Anthropic also hosts the approval flow and the billing, so a platform has no metering or invoicing to build. Anthropic says this lets platforms launch faster.

Each side has its own view of usage. The platform can get the request count, token usage and models used for each linked customer, in Console or programmatically with the Usage and Cost Analytics API (beta). The customer sees spend for each linked platform in Console, can set a monthly spend limit per platform or a default that applies to each one, and can unlink from Console at any time.